**Resuming a half-finished ticket after the history is gone**

"Priority: NOT YET SET" and "Team: NOT YET ASSIGNED" described TICKET-3 in a support-agent run that the Claude Cookbook published on November 24, 2025. Beside them stood the steps already done (fetch, classify) and those remaining (research, priority, route, draft, complete). The earlier messages had been cleared, yet Claude finished TICKET-3 from these notes and went on to TICKET-4 and TICKET-5. The notes belonged to the summary produced by SDK-based compaction, the `compaction_control` feature of the beta tool runner (`client.beta.messages.tool_runner`) in the Anthropic Python SDK, 0.74.1 or later. Server-side compaction is the recommended route on Opus 4.6.